**Is it safe to group my upload report by `label_name`?**

*It's readable and it's right there in the response, so it seems the easy choice.*

Grouping on it leaves holes. In a Microsoft Purview label entry from Claude's Compliance API (beta for Claude Enterprise), `label_name` is optional and holds the name stored in the file. Files uploaded before December 9, 2026, have none, some newer files don't store one, and the Activity Feed never returns it. When present, it can differ from the label's display name in Microsoft Purview.

Group by `label_id`, the GUID that every entry has. For readable headings, list your labels in Microsoft Purview and map each `label_id` to its display name.